**Briefing for organization administrators: new Workspaces, roles and member limits in the Claude platform API**

**Seeing and adding Workspaces.** One path in the Workspaces API serves both purposes. GET `/v1/organizations/workspaces` returns the list of the organization's Workspaces, while POST `/v1/organizations/workspaces` creates one.

**When a new Workspace is the remedy.** The error `user_profile_cleared`, returned with HTTP status 400, is resolved by creating a Workspace. It appears when a user profile was removed from a Workspace by an earlier delete of that profile. From then on, that Workspace can't have a user profile attached again, and the documented fix is to create a new Workspace for the user profile.

**Role names.** The API defines the type `WorkspaceRole` with five values:

- `"workspace_admin"`
- `"workspace_billing"`
- `"workspace_developer"`
- `"workspace_restricted_developer"`
- `"workspace_user"`

A second type, `NoBillingWorkspaceRole`, drops `"workspace_billing"` and keeps the other four: `"workspace_admin"`, `"workspace_developer"`, `"workspace_restricted_developer"` and `"workspace_user"`. A value typed as `NoBillingWorkspaceRole` therefore has four options, and the billing role is not among them.

**Member ceiling.** The error `workspace_member_limit_exceeded` also uses HTTP status 400. It signals that the workspace has already reached the member limit that Anthropic set for it. Its details object, `WorkspaceMemberLimitExceededErrorDetails`, lists only the `error_code`.